The night before a partners' meeting, a CFO at a venture fund wants a few figures from the books. He doesn't want to build a report, and he expects a partner to ask where each number came from.

Ceviche MCP is meant for this case. Ceviche is the finance operations platform his team uses for bills, approvals and allocations, and Ceviche MCP is the connection that gives Claude read-only access to the team's books there. According to Ceviche's listing in the Claude marketplace, a CFO or finance lead can ask questions in plain language and "get answers with exact numbers and links back to the records."

So he types his question to Claude as an ordinary sentence. By Ceviche's account, the reply carries the precise amount along with links he can follow to the underlying entries when the partner asks.